# Near-miss report: the rollout strategy that Helm dropped

**System:** the Claude Enterprise MCP tunnel stack, installed from its Helm chart and deployed through Argo CD.

**What we wanted.** Our tunnel has to run at the tunnel client limit. In that situation, the rollout strategy should stop an old pod before it starts a new one. No Argo CD instructions exist for this setting, so the Helm instructions apply to us.

**What went wrong.** An engineer pasted the strategy as a new block above the `gateway` key that the file already had:

```yaml
gateway:
  strategy:
    type: RollingUpdate
    rollingUpdate: {maxSurge: 0, maxUnavailable: 1}
gateway:
  drainSeconds: 120
```

With a key repeated in `values.yaml`, Helm uses the final block alone, and it does so silently. The strategy would have been discarded. A teammate spotted the duplicate before we applied anything.

**The fix.** `strategy` belongs under the existing `gateway` key:

```yaml
gateway:
  drainSeconds: 120
  strategy:
    type: RollingUpdate
    rollingUpdate: {maxSurge: 0, maxUnavailable: 1}
```

We kept `drainSeconds`, which is the time that a stopping tunnel client allows for open calls to end. Our 120 seconds lies between the default of 60 and the ceiling of 300. We then applied the change, which any edited setting on a running install requires.

**Remaining risk.** If this strategy runs with a single replica, the cluster loses its connection for the length of the rollout. Should the replacement pod fail to connect, the connection stays down.

**Follow-up actions.**

- Search `values.yaml` for an existing key before adding a block.
- Run `helm show values` with the chart address to read all chart values when planning an edit.